A mountain hut's reservation agent is followed over a flaky satellite link. The developer reconnects only on SDK errors, yet an idle connection sometimes dies with an error from the JavaScript runtime itself and takes the listener down.

The TypeScript reference custom tool loop for Claude Managed Agents treats failures by phase. While reading an open stream, every error leads to a reconnect, because some runtimes raise their own error when a stream times out. While opening the stream, retrieving the session or listing history, the rule is stricter:

```typescript
} catch (error) {
  if (!(error instanceof Anthropic.APIError)) throw error;
  const status = error.status ?? 500;
  if (status < 500 && ![408, 409, 429].includes(status)) throw error;
  console.log(`Connecting failed, retrying: ${error}`);
} finally {
  stream?.controller.abort();
}
await sleep(1000);
```

Only an `Anthropic.APIError` with status 408, 409, 429, 5xx or none is retried. Every attempt ends by aborting its stream, and the next begins a second later.